"Mapping Your Current AI Use", an exercise in Claude Academy's AI Capabilities and Limitations course, includes a step that follows the listing of recent AI tasks. For each task, the learner writes one line on whether the output landed on the first try or had to be reworked before it was usable. A quick gut check is enough, and learners are told not to overthink it.